Nine tools appear under the Tools heading of one Claude marketplace entry for cap table, investor and legal data: the Carta listing. Three have single-word names: `welcome`, `discover` and `fetch`. Two mention contexts, `list_contexts` and `set_context`, while `list_accounts` and `get_current_user` mention accounts and the current user. The last two, `cap_table_chart` and `cap_table_healthcheck`, carry the cap table prefix. Together these make up the tool list shown for the Carta integration for Claude.